A study pharmacist finds that a box of investigational drug has gone missing. Nobody was hurt, and she wonders whether the protocol treats this as a reportable safety matter at all. Anthropic's clinical-trial-protocol skill lists loss of study drug or device among its examples of unanticipated problems, which are unexpected, research-related events that suggest greater risk than previously known.

The full list of examples for protocol Section 8.4 has seven entries: a cluster of similar adverse events suggesting increased risk; a single occurrence of serious injury that was not anticipated; a protocol deviation that increases risk to participants; a breach of confidentiality; loss of study drug or device; a participant's complaint about research conduct that raises safety concerns; and an error in the informed consent process that affects participant rights or welfare.